**Q: I used to set Microsoft 365 tools in Claude to "Needs approval", and I can't find that option anymore. And how is it different from blocking?**

**Needs approval** is now called **Always ask**. It's one of the organization-wide limits that Team and Enterprise plans can put on each Microsoft 365 connector tool. With **Always ask**, Claude asks at least the first time it uses the tool in a conversation, which doesn't promise a prompt on every use. Members also lose the option to choose **Always allow** for that tool. **Blocked** goes further: Claude can't use the tool through this connector for any member.